`delivery` is an object that the Compliance API attaches to some messages in Claude Tag session transcripts, which Claude Enterprise organizations fetch from the remote session endpoints. It describes how the message arrived and names the sender when one was recorded. Messages carrying it have the `user` role, yet they reached the session outside a person's turn, coming from another Claude session or from another bot's Slack post. Most such messages are returned this way, which is not the same as all of them.